**`remoteFileDownloads` in Claude Desktop on 3P**

`remoteFileDownloads` ("SSH and WSL file downloads") is an enum key in Claude Desktop on 3P, available since version 5.1231.0. It controls which files users can download from an SSH host or WSL in Code, and it accepts `all`, `limited` or `none`. When unset, it allows documents, images and small text. With no admin policy, however, unset means `all`, which covers everything but blocked types. A configuration file installed by a script should therefore set `limited`.